A travel agency's Python chat assistant condenses long conversations, and afterwards it sometimes forgets a seat preference or a promised callback.

Summaries inherently lose information. The November 24, 2025 Claude Cookbook tutorial on SDK-based context compaction (replacing history with a summary past a token threshold) recommends custom summary prompts to preserve critical details. The advice covers automatic `compaction_control` (Anthropic SDK 0.74.1 or later) and manual chat loops like this one, where `client` is the API client and `MODEL` the model name:

```python
SUMMARY_PROMPT = """Summarize this conversation. Preserve user preferences,
booking details and any promises made to the user.
Wrap your summary in <summary></summary> tags."""

summary_response = client.messages.create(
    model=MODEL,
    max_tokens=4096,
    messages=messages + [{"role": "user", "content": SUMMARY_PROMPT}],
)
summary_text = "".join(
    block.text for block in summary_response.content if block.type == "text"
)
messages = [{"role": "user", "content": summary_text}]
```

For Opus 4.6, server-side compaction is recommended instead.